The Qualifications panel in the Claude Console is where an organization Admin checks a workspace against the requirements of a program that Anthropic issued to the organization. The Admin opens the workspace, selects "Manage," then "Programs," and reviews the panel. After fixing the unmet requirement, the Admin selects "Rerun," and the program shows Active for the workspace.